Before a company building on Claude Platform can give one of its own customers zero data retention (ZDR), it has to flag that customer as eligible on the customer's user profile. Doing so changes a single attestation and leaves the profile's other attestation keys untouched. The request must opt in to `platform-efs-attestation-2026-11-05` through the `anthropic-beta` header, and betas with names starting with `user-profiles-` must be left out of that header. The call is `POST /v1/user_profiles/{id}`, and the entry it writes is `efs_edc_20261119` under `policy_attestations`.